Starting a conformance scenario for a Model Context Protocol (MCP) SEP was meant to be supported by a scaffolding tool in the conformance repository. Adding that tool was planned to happen before the proposal that specified it, SEP-2484 (created 2026-03-27), became `Final`. The invocation, with `<number>` replaced by the number of the SEP being tested, is:

```
npx @modelcontextprotocol/conformance new-scenario --sep <number>
```

The package is `@modelcontextprotocol/conformance`, and the subcommand is `new-scenario`.